Before an overnight run that classifies a backlog of city pothole reports, a civic tech volunteer needs to size her request throttle. Her script uses an OpenAI SDK aimed at `https://api.anthropic.com/v1/` and posts to `/v1/chat/completions`, so she searches for a limit listed under that path.

The numbers to look up are those for the Messages endpoint. Rate limits in the OpenAI SDK compatibility layer, which lets OpenAI clients call Claude models, follow Anthropic's standard limits for `/v1/messages`. She sets her pacing from those limits. Response headers help the script adapt: `x-ratelimit-remaining-requests`, `x-ratelimit-remaining-tokens`, and `retry-after` are fully supported. The request limit arrives in `x-ratelimit-requests` and the token limit in `x-ratelimit-tokens`, because `x-ratelimit-limit-requests` and `x-ratelimit-limit-tokens` are not returned.